# One Word Changed: Flipping `allow` to `block` in a New Claude Tag Entry

Take two request bodies for the Claude Tag API (beta, Claude Enterprise organizations only) that differ in a single word. Each adds a domain entry, also called a Bundle Domain, to a Bundle. An entry needs a `match` object, which picks out requests, and an `action` object.

```json
{"match": {"hosts": ["files.example.com"]}, "action": {"type": "allow"}}
```

```json
{"match": {"hosts": ["files.example.com"]}, "action": {"type": "block"}}
```

The two entries are not mirror images, because omitted fields are filled in according to the action.

**Methods widen.** The allow version covers `GET`, `HEAD` and `OPTIONS`. The block version covers every method. An explicit list may draw on `GET`, `HEAD`, `POST`, `PUT`, `PATCH`, `DELETE` and `OPTIONS`, and `null` stands for every method.

**Ports widen too.** The allow version matches port `443` alone, whereas the block version matches every port. Listed ports run from 1 to 65,535. A block entry may state "every port" with `"ports": null`, but an allow entry has to supply a list.

**Paths stay put.** With `path_patterns` absent, both versions match every path, and sending `null` gives the same result. The field is `pathPatterns` in Java and PHP and `PathPatterns` in C# and Go.

**Hosts have no default.** Neither version may omit `hosts`.

Some bodies cannot be flipped at all. An allow entry whose only host is `*` matches every host and is permitted, yet the same `match` with `{"type": "block"}` is not, since `*` is reserved for allow entries that list no other host. In the opposite direction, a block entry with `"ports": null` cannot become an allow entry until its ports are written out as numbers.